Consider a team that replaced the certificate authority (CA) on its Claude Enterprise MCP tunnel and later switched back to the previous one. A proxy on an added host might still be serving a certificate from the CA that the team abandoned, and so might any other proxy. When the engineer builds the expected list for the tunnel check, that possibility is the reason to add the new CA's fingerprint.